**`/mcp` in a local Claude Desktop Code session**

Typing `/mcp` in a local Code session opened a view of that session's MCP servers, a feature added in Claude Desktop v1.40609.0 (2026-08-27). The view listed servers from four places: `.mcp.json`, `~/.claude.json`, plugins, and the user's claude.ai connectors. It showed live status and offered Connect, Reconnect and Re-authenticate actions.

```
/mcp
```